For a yoga studio's scheduling assistant, a developer needs a function Claude can call where title and times are always supplied, while invitees and repetition are sometimes absent. The question is how to lay that function out.

The Anthropic Python SDK's `@beta_tool` decorator prepares a function for the beta tool runner, which executes the tool-calling loop, and it derives the input schema from the signature. The idiomatic form gives every parameter a type hint and gives optional ones a `None` default. Its docstring opens with a summary and explains each parameter under `Args:`, and it returns a string, here built with `json.dumps`.

```python
@beta_tool
def create_calendar_event(
    title: str,
    start: str,
    end: str,
    attendees: list[str] | None = None,
    recurrence: dict | None = None,
) -> str:
    """Create a calendar event with attendees and optional recurrence.

    Args:
        title: Event title.
        start: Start time in ISO 8601 format.
        end: End time in ISO 8601 format.
        attendees: Email addresses to invite.
        recurrence: Dict with 'frequency' (daily, weekly, monthly) and 'count'.
    """
    return json.dumps({"event_id": "evt_123", "status": "created", "title": title})
```

Import the decorator with `from anthropic import beta_tool`.